**Q: Our MCP server is already packaged as a `.mcpb` file. Can the plugin we're submitting to the Claude plugin directory just point at that?**

You'd be better off declaring the server directly. The directory expects each MCP server in a plugin to be declared either with `command` and `args` or with `url`, and not as a `.mcpb` or `.dxt` bundle. What happens with a bundle depends on where it comes from. In general it holds the plugin for a reviewer with the finding **Bundled MCP server not inspected**. A bundle that is fetched from a URL is treated more strictly and blocks the submission.

For a local server, run a file inside the plugin, for example `node ${CLAUDE_PLUGIN_ROOT}/server.js`. Claude Code sets `${CLAUDE_PLUGIN_ROOT}` to the plugin's installation directory.